**Q: Claude Enterprise is asking me to fill in tags while I create a project. What are these, and does it matter what I type?**

Those are project tags, a beta feature on Claude's Enterprise plan that is used to track spend by cost code. If your organization requires them, setting a value for each required tag is a step in creating a project.

What you type does matter, because tags are not private. Tag names and tag values are visible to all users in your organization. Keep sensitive information out of them, and enter only values that you're comfortable with any colleague reading. This step appears only for Enterprise users whose organization requires project tags.